**`tool_result` blocks: position and cutoff in async calls**

`tool_result` blocks lead every `user` message on the Claude API, and messages that carry late results for async tool calls are no different: results first, text afterwards. The blocks need no particular sequence relative to each other. There is also a cutoff per call. Once its final result has gone out, the application sends nothing further for that call and drops whatever output arrives later.